**Where do the expected savings for Claude API cost levers come from, and how literally should I read them?**

They come from Anthropic's published runs. Read them for two things only: the direction of an effect and its rough size. They tell you which way a lever such as prompt caching or batch processing should move your spend and approximately how much, which helps when ranking what to try. They are not guarantees, so don't promise a stakeholder the same result. To get a figure that holds for your project, apply the lever as a single change, run it against your eval, and measure what happened before keeping or reverting it.